**Decision guide: how to tailor a Claude security review**

Among the benefits over traditional SAST (static application security testing) that the README of anthropics/claude-code-security-review claims for the Claude Code Security Reviewer are detailed explanations of why something is a vulnerability and how to fix it, and "Adaptive Learning", meaning customization with organization-specific security requirements. The right way to customize depends on which tool you use and what you want to change.

**Are you using Claude Code's `/security-review` slash command, and do its results suit you?** Then leave it as it is. The default command is designed to work well in most cases.

**Does the slash command need to reflect your own security needs?** Copy `security-review.md` from the repository's `.claude/commands/` folder into your project's `.claude/commands/` folder, then edit your copy. One possible edit is to add organization-specific directions to the false positive filtering instructions.

**Are you using the GitHub Action, and does its filtering not match your goals?** False positive filtering, the step that removes low-impact or false-positive-prone findings, can be tuned as needed for a given project's security goals. The action's `false-positive-filtering-instructions` input takes the path to a text file of custom filtering instructions.

**Do you want to add to the scan itself?** The `custom-security-scan-instructions` input takes the path to a text file that is appended to the audit prompt.

Both custom scanning instructions and custom false positive filtering instructions are documented in the repository's `docs/` folder. For the GitHub workflow itself, the README recommends the Claude Security plugin's GitHub Action instead of this action.